An organization with lots of active Slack channels may see Claude slowed by a limit even though its monthly Claude Tag budget is far from used up. Money and speed are controlled separately. The spend limit bounds only what the organization is charged. The pace of starting threads and delivering messages is bounded by Claude Tag's own throughput limits.